A new hire on an infrastructure team has requested a tunnel's secret and sees several strings in the reply. She is unsure which one starts the tunnel, and she is about to paste the whole reply into a team chat to ask.

She should hold off on pasting. The reply from the Claude API's Tunnels API endpoint `POST /v1/tunnels/{tunnel_id}/reveal_token` is a `BetaTunnelToken` object, and its `tunnel_token` string is the connector token used to run the tunnel. It must be treated as a credential. The neighboring `id` field is something else: an identifier for the current token value, which changes on rotation.

The Tunnels API is in research preview. Calls require the `anthropic-beta: mcp-tunnels-2026-06-22` header, and the API may change without a deprecation period.